A landscape-design app draws a progress bar of agent spending against a cap. It works for trial users, whose sessions have a cap, and breaks for paying users, whose sessions do not.

The bar is fed by `session.usage` events from Claude Managed Agents (beta). Each event is a snapshot of the session's cumulative usage and tracked list cost. It carries the usage totals, and it includes the budget only if the session has one. For sessions without a budget, the app should show the cost so far and skip the bar.

Two details keep the figures right. Because the totals are cumulative, the newest event replaces the previous one and is not added to it. A Managed Agents budget's amount is in cents, so "500" is $5, and the cap's label needs that conversion.